**Q: At what point does the competitive-analysis skill in anthropics/financial-services actually let Claude start making slides?**

A: Only after you approve an outline. In Phase 2 of the `competitive-analysis` skill in Anthropic's anthropics/financial-services repository, Claude proposes slide titles with one-line content notes and waits for a yes: "Do not create slides until the outline is approved." The skill reasons that a competitive deck is 10-20 slides of interlocking content, so rebuilding over one wrong slide is expensive, while the outline is cheap to revise. At this stage it suggests the `ask_user_question` tool for structural choices the user likely has opinions on: the positioning visualization (2×2 matrix, radar or tier diagram) and how competitors are grouped (by business model, segment or posture).